Daffy MCP, a Claude marketplace plugin for checking a fund at the donor-advised fund Daffy, runs everything through the user's existing Daffy account with their normal login. Its listing also states: "Read-only questions never change anything." That statement is about read-only questions specifically, and the plugin's tool list includes `cancel_donation` alongside tools such as `get_fund_balance` and `list_donations`.